Claude Sonnet 5 goes by `claude-sonnet-5` on the Claude API and Microsoft Foundry, and by `global.anthropic.claude-sonnet-5` on Amazon Bedrock (bedrock-runtime). A list of these strings tells a developer what to use, though not how model IDs, aliases, and pinned snapshots work. Claude Platform gives that explanation at https://platform.claude.com/docs/en/about-claude/models/model-ids-and-versions, on the page named "Model IDs and versioning".